A plugin skill in Claude Code is a skill that a plugin provides, and you remove it by acting on the plugin. Disable or uninstall the plugin from the `/plugin` menu, or uninstall it with this command:

```
/plugin uninstall <plugin-name>@<marketplace-name>
```

Claude Code unloads the plugin's skills when the change applies or when you restart.